A real-estate listing tool has a Python Flask backend and uses Claude Managed Agents to draft descriptions. Its developer is about to expose a public route for Anthropic's state-change notifications and needs it to turn away forged requests while confirming genuine ones.

Managed Agents webhooks are HMAC-signed, and the Python SDK's beta method `client.beta.webhooks.unwrap()` verifies them. The call goes inside a try block. An exception leads to a 400 response, and a handled event leads to an empty 204.

```python
import anthropic
from flask import Flask, request

client = anthropic.Anthropic()  # reads ANTHROPIC_WEBHOOK_SIGNING_KEY from env
app = Flask(__name__)


@app.route("/webhook", methods=["POST"])
def webhook():
    try:
        event = client.beta.webhooks.unwrap(
            request.get_data(as_text=True),
            headers=dict(request.headers),
        )
    except Exception:
        return "invalid signature", 400

    # handle event here
    return "", 204
```

`request.get_data(as_text=True)` supplies the raw body that verification requires. Any 2xx status acknowledges the delivery.